A repository newly added from the Claude Code Review admin page begins in the mode that produces the highest number of reviews. Each push to a pull request triggers one, which multiplies cost by the push count. An organization that wants fewer reviews can switch to **Once after PR creation** or **Manual (@claude review)**, because the repository's **Review runs** setting starts at **After every push**.